**My schema marks `stop_reason` as required on advisor results, and validation fails for one of our two configs. Why the inconsistency?**

Make the field optional. With the Messages API advisor tool (beta), where an executor model consults an advisor model, `stop_reason` appears on a result only when the tool definition sets `max_tokens`. Check the failing config: if it leaves `max_tokens` out, its results omit the field entirely. The rule is identical for plaintext `advisor_result` and encrypted `advisor_redacted_result` content.

When present, the field explains why the advisor sub-call stopped, and it uses the same values as the top-level Messages API `stop_reason`. Expect `"end_turn"` in the typical case and `"max_tokens"` when the advisor ran into the cap you configured.